**Q: I think the per-user outbound calling scopes in Zoom Phone all share the name `user_outbound_calling_rule`, even the read one. Have I got that right?**

You have. The granular OAuth scopes reference bundled with the Zoom plugin for Claude (anthropics/knowledge-work-plugins) lists `phone:read:user_outbound_calling_rule`, `phone:write:user_outbound_calling_rule`, `phone:update:user_outbound_calling_rule` and `phone:delete:user_outbound_calling_rule` for user-level outbound calling, and each carries an `:admin` or `:master` suffix.

As a concrete pairing, "List user level outbound calling exception rules" goes with `phone:read:user_outbound_calling_rule:admin` or `phone:read:user_outbound_calling_rule:master`, and "Add user level outbound calling exception rule" goes with `phone:write:user_outbound_calling_rule:admin` or its `:master` form. Among the outbound calling levels, only the account level uses a `list_` name for reads.